On a university lab computer, a graduate student named Hana Kowalski tried to get the redesigned chat panel and sessions list in her coding assistant, and she wondered whether her installed copy was too old to support it.

The version number answers that. New Look, the redesign of the chat panel and sessions list in the Claude Code extension for VS Code, works in version 2.1.333 or later of the extension. If Hana's extension is older than 2.1.333, she needs a newer version before New Look will work. At 2.1.333 or above, she can check New Look (`claudeCode.newLook`) on the User tab of VS Code settings and reload the window. That minimum differs from 2.1.339, the version from which first installs in desktop VS Code have New Look on by default.